**Q: Got a snippet for keeping user-supplied paths inside a root folder in a local MCP server? TypeScript or Python.**

Both versions appear in the security reference of the `build-mcpb` skill, in Anthropic's `mcp-server-dev` plugin. The TypeScript function `safeJoin` uses `node:path`. It resolves the full path, computes the path relative to the root, and throws when that relative path starts with `..` or is absolute:

```typescript
import { resolve, relative, isAbsolute } from "node:path";

function safeJoin(root: string, userPath: string): string {
  const full = resolve(root, userPath);
  const rel = relative(root, full);
  if (rel.startsWith("..") || isAbsolute(rel)) {
    throw new Error(`Path escapes root: ${userPath}`);
  }
  return full;
}
```

The Python equivalent, `safe_join`, resolves the joined path with `pathlib` and raises `ValueError` when the result is not relative to the resolved root:

```python
from pathlib import Path

def safe_join(root: Path, user_path: str) -> Path:
    full = (root / user_path).resolve()
    if not full.is_relative_to(root.resolve()):
        raise ValueError(f"Path escapes root: {user_path}")
    return full
```